On tricky tasks, a backend developer copies Claude's plan out of Claude Code, asks a second model in another window for an opinion, and pastes the answer back. He wonders whether that second opinion could happen inside the session.

Claude Code's advisor tool consults a second model for guidance at key moments during a task. The command `/advisor [model|off]` enables or disables it. As the model argument it accepts `fable`, `opus`, `sonnet`, or a full model ID, and `fable` requires Fable access.

To turn it on:

```
/advisor opus
```

To turn it off:

```
/advisor off
```

There is an important warning before he makes this part of his team's routine: the advisor is deprecated and turns off starting in January 2027. A workflow built around `/advisor` will not last beyond that shutdown.